An automation engineer at a streaming radio service wants a closed ticket in the team's tracker to mark the matching Claude security item as done. She searches the Compliance API for a call that writes the sign-off and finds none.

The sign-off she has in mind is an attestation in Security posture, the claude.ai page that compares settings with Anthropic's recommended controls. An attestation is a person's recorded statement of how the organization stands on a control. The Compliance API reads attestations and cannot make them.

Her workflow needs a human step. The closed ticket can notify someone who is able to attest, and that person opens **Security posture** under **Organization settings** in claude.ai and saves the attestation there. Her script can then watch the Activity Feed, which records an activity when someone attests to a control.